`/workspace` appears as the working directory throughout the self-hosted sandbox samples for Claude Managed Agents (beta), but it is not the default. A self-hosted worker runs in the current directory until you set `--workdir` on the `ant` CLI, or `workdir` (Go: `Workdir`) in the SDK. The path is also where Anthropic's cloud sandboxes store skills and repositories. Whenever your worker uses some other directory, edit the agent's system prompt so that Claude can find the skill files.

```bash
ant beta:worker poll --workdir /workspace
```